**Syntax of the `ANTHROPIC_CUSTOM_HEADERS` value**

The value of `ANTHROPIC_CUSTOM_HEADERS` is a list of `Name: value` pairs, one per line, and `ant`, the command-line tool for the Claude API, attaches each pair to its requests as an HTTP header.

```bash
ANTHROPIC_CUSTOM_HEADERS="X-Team: docs
X-Environment: staging" ant models list
```

Only the latest version of `ant` supports it, and the CLI ignores it on Claude Models on Google Cloud (Anthropic managed). Once exported, the variable also affects any other program in that terminal that reads it, a group that includes Claude Code and programs built on the SDK.